Input-token billing applies when the content of an uploaded file is used in a Messages API request, which references the file by its `file_id` in a content block. Putting the file into storage, listing what is stored and deleting a file carry no charge. This is the pricing rule of the Claude Files API, whose upload, list and delete operations are free.